A plugin in Claude Code is a bundle of customizations that can be shared. Anthropic's June 18, 2026 article on steering Claude Code says many customization methods can be packaged this way, and it names four: skills, subagents, hooks, and output styles. The article suggests bundling once a few of these are working, in order to share a coherent setup across teammates or projects.